**Got a `400` saying my repo URL must be on `github.com`. Is self-hosted Claude Managed Agents GitHub-only?**

It isn't; the wording of that error is misleading. A self-hosted server returns this `400` for any repository URL whose host is missing from `git.allowed_hostnames`, the setting that lists permitted Git hosts. The message mentions `github.com` even when your list contains other hosts.

Read the error as "this host isn't on the list" and compare your URL with the entries. Matching is exact, with no wildcards and no subdomain coverage. An entry permits port 443 unless it names a different port, as `git.example.com:8443` does. Add or correct the host in the settings file, then restart your servers.